A Zoom webhook request body, as used by the example server in the Zoom plugin for Claude (anthropics/knowledge-work-plugins), has two fields that the handler unpacks: `event`, the name of what happened, and `payload`, the data about it. Under `payload.object`, the `topic` field holds the meeting's topic. For join and leave events, the participant's name sits at `payload.object.participant.user_name`.

```javascript
const { event, payload } = req.body;

console.log(`✅ Meeting started: ${payload.object.topic}`);
console.log(`👋 ${payload.object.participant.user_name} joined`);
```